Every month, the finance lead at a language-learning startup asks for one spreadsheet of Claude token consumption and spending. The developer who prepares it copies numbers by hand from the Claude Console's Usage page and Cost page. The company has now added claude.ai for its curriculum writers, and she expects to need a second reporting tool.

The Usage and Cost Analytics API fits both cases. It reports token usage and cost, and it works for either kind of Claude organization: a Claude Console organization, used for building with the Claude API, and a Claude Enterprise organization, used for Claude apps such as claude.ai. She first gets the credential that a program uses to manage an organization, an Admin API key or token. Her script then calls the Usage and Cost Analytics API for each organization and fills the spreadsheet from the results.